**Q: Quick bake-off planned between models, and my test harness is written against the OpenAI SDK. Must I rewrite it to try Claude? A teammate also asked about Swift.**

No rewrite is needed to reach Claude. OpenAI SDK compatibility is a layer that lets you call the Claude API using the OpenAI SDK. Its intended purpose is testing and comparing models, which matches your bake-off, so treat it as a tool for that kind of evaluation.

For your teammate, there is Apple Foundation Models, a Swift package that makes Claude available as a language model in Apple's Foundation Models framework. Both are Messages API features.